At a commercial greenhouse, an agent reviews sensor logs for 150 growing bays and has a tool that changes watering schedules. The developer put a permission policy on that tool and worries that helpers created on the fly during a big job could get around it.

In Claude Managed Agents (beta), those helpers are agents defined by a dynamic workflow, which the session's agent writes to spread work over many threads. Their tools keep their permission policies, so the watering tool is governed the same way inside a run as outside it.

A workflow-defined agent receives the session agent's `tools`, `mcp_servers` and skills. Today it receives all of them, but the API doesn't promise that, so the greenhouse code shouldn't treat full inheritance as guaranteed. An agent listed in `workflows.predefined_agents` is a different case, because it runs with its own configuration.